Text going to Claude and text coming from Claude are wrapped in differently labeled messages in the Anthropic API. On the way back, the generated output arrives in a message labeled "assistant". On the way in, the question or other input is wrapped in a message labeled "user", and that message goes into a list of messages that the request carries.